To get past an install error months ago, the developer of a font-licensing agent ticked the option that lets the sandbox download libraries. The agent no longer installs anything, and the option looks harmless enough to leave on.

It opens more than registries. In a Claude Managed Agents (beta) cloud environment with `limited` networking, setting `allow_package_managers` (Java, PHP: `allowPackageManagers`; C#, Go: `AllowPackageManagers`) to `true` opens the package manager hosts to sandbox code. Those include every repository and path on `github.com`, `gitlab.com` and `bitbucket.org`, where anyone can publish content and where code in the sandbox can upload files.

The recommended value is `false`. The exception is an environment whose `packages` (C#, Go: `Packages`) setting lists packages, which requires `true`. This environment lists none, so the developer switches the option off, then stops the running sessions and starts new ones, since running sessions can keep the old limits.